Delete Session (`DELETE /v1/sessions/{session_id}`), the beta Claude API endpoint that permanently deletes a Managed Agents session, accepts three headers that are each marked optional:

- `anthropic-version`, a string
- `anthropic-beta`, an array of `AnthropicBeta` values
- `anthropic-workspace-id`, a string

Example requests for the endpoint set the first to `2026-10-21` and the second to `managed-agents-2026-04-01`. The third appears in the example request for Claude Platform on AWS.